A shell may have `ANTHROPIC_API_KEY` or `ANTHROPIC_AUTH_TOKEN` exported at the moment you want the Claude Platform `ant` CLI to authenticate with a named profile instead. The latest `ant` version has a flag for this. Provided that no key or token is piped in, requests made with it disregard both variables and discard `Authorization` and `X-Api-Key` lines from `ANTHROPIC_CUSTOM_HEADERS`. The flag is `--profile`, as in `ant --profile other-ws models list`.